# Questions and answers: tokens and context in Claude Code 2.0.70 to 2.0.74

**How can I see a breakdown of context inside a session?**

Run `/context`. Claude Code 2.0.74 (December 19, 2025) improved the visualization for this command in three ways: skills and agents were grouped by source, slash commands were shown, and the view was sorted by token count.

**My status line shows a context percentage. Which field should it use?**

Use `current_usage`. Claude Code 2.0.70 (December 15, 2025) added this field to the status line input, the data that a status line receives, and its stated purpose was to enable accurate context window percentage calculations.

**Which of the two should I reach for?**

The `/context` command fits an on-demand look at grouped and sorted entries. The `current_usage` field fits a percentage calculated for the status line.

**I run Claude Code on Bedrock. Does token counting honor my base URL variable?**

Claude Code 2.0.71 (December 16, 2025) made the `ANTHROPIC_BEDROCK_BASE_URL` environment variable respected for token counting and for inference profile listing. This change was specific to Bedrock.

**Did 2.0.70 change anything for plugins?**

Yes. It added an auto-update toggle for plugin marketplaces, giving control over automatic updates for each marketplace separately.

**How do I know whether my installation is recent enough?**

Run the following command and compare the number with the versions above:

```bash
claude --version
```